The clock on a 5-minute Claude prompt cache entry begins when a request starts, not when its response finishes. Arriving late is costly: once the entry has lapsed, whatever request comes next pays the write price for the prefix, even a `max_tokens: 0` refresh. So measure from the previous request's start, refresh inside 4 minutes, and continue at 4-minute intervals until a new turn comes or the session is over. That is the schedule for keep-alive requests.